Eight sequencing files sit on a technician's drive, from two control and two treated libraries, and she has to tell the pipeline which files belong together. For nf-core/atacseq 2.1.2, the bio-research plugin's reference (in anthropics/knowledge-work-plugins) describes a CSV samplesheet with four columns, all required. `sample` is the condition or group identifier, `fastq_1` is the absolute path to R1, `fastq_2` is the absolute path to R2, and `replicate` is an integer replicate number. Paired-end data is required.

Replicates of one condition share the `sample` name and differ in `replicate`:

```csv
sample,fastq_1,fastq_2,replicate
CONTROL,/path/to/ctrl_rep1_R1.fq.gz,/path/to/ctrl_rep1_R2.fq.gz,1
CONTROL,/path/to/ctrl_rep2_R1.fq.gz,/path/to/ctrl_rep2_R2.fq.gz,2
TREATMENT,/path/to/treat_rep1_R1.fq.gz,/path/to/treat_rep1_R2.fq.gz,1
TREATMENT,/path/to/treat_rep2_R1.fq.gz,/path/to/treat_rep2_R2.fq.gz,2
```

She writes one row for each of her four libraries.